**I believe the RIA Sign plugin for Claude has tools for managing things after sending, like reminders, templates and even my plan. Is that so, and what are they called?**

That's correct. Twelve tools in the RIA Sign plugin deal with envelopes (the sent signature requests you track), templates and the account:

- Envelopes: `get_envelope`, `list_envelopes`, `cancel_envelope`, `send_reminder`, `download_signed_pdf`
- Templates: `save_template`, `edit_template`, `get_template`, `list_templates`
- Account: `list_contacts`, `get_usage`, `upgrade_plan`

These match the plugin's management features: tracking envelope status, reminding signers, cancelling envelopes, downloading the signed PDF, saving reusable templates, and listing contacts, templates and usage. The plugin connects to your RIA Sign account through OAuth.